Raw events and helper events reach Ruby code through one loop when a Claude API request with tools is streamed. A developer curious about which events appear can open a new stream with the `tools:` parameter in the Anthropic Ruby SDK and print each event's Ruby class. The variable `tools` below stands for the tool definitions. The iterator that yields both the raw and the helper events is `stream.each`.

```ruby
stream = client.messages.stream(
  model: :"claude-opus-5-6",
  max_tokens: 64000,
  messages: [{ role: "user", content: "Use a tool to answer" }],
  tools: tools
)

stream.each { |event| puts event.class }
```